**How to move a workspace from `anthropic_workspace` to `anthropic_beta_workspace`**

The Anthropic Terraform provider (`anthropics/anthropic`) has two types for the same workspace. The type `anthropic_beta_workspace` carries the arguments still in beta, and it adds `inference_data_privacy`, which attaches External Storage. A workspace should be managed by only one of the two types, so adopting the beta type means releasing the workspace from its old Terraform address and bringing it in at a new one.

**With Terraform 1.7 or later**

1. Add a `removed` block for the old `anthropic_workspace` address, and give it `lifecycle { destroy = false }`.
2. Add an `import` block for the new `anthropic_beta_workspace` address.

**Before Terraform 1.7**

1. Run `terraform state rm` on the old address.
2. Run `terraform import` on the new address.

**The shortcut that doesn't work**

Editing the `resource` block so that only the type changes, from `anthropic_workspace` to `anthropic_beta_workspace`, does not move the workspace. The result depends on `deletion_protection`:

- While `deletion_protection` is on, the plan fails.
- Otherwise, the plan archives the existing workspace and creates another one.

In neither case does the original workspace end up under the new type. The `removed` and `import` blocks, or the two commands on older Terraform versions, are the documented ways to make the move.